A regional airline wants a maintenance assistant that reads PDF manuals, reasons through faults, and calls a parts inventory system. Its finance office will only approve spending that arrives on the company's Azure bill, and the engineers worry that an Azure route would mean a reduced feature set.

Claude in Microsoft Foundry fits this case. It launched on November 18, 2025, bringing Claude models to Azure customers with Azure billing and OAuth authentication. The launch gave access to the full Messages API, including extended thinking, prompt caching in both 5-minute and 1-hour forms, PDF support, the Files API, Agent Skills, and tool use. For the airline, PDF support covers the manuals, extended thinking covers fault analysis, and tool use covers the inventory calls, with requests authenticated through OAuth and charges billed by Azure.